Chris Merrick is the cofounder and CTO of Omni, a company whose analytics platform is powered by Claude models. In a session at Code with Claude, he showed three aspects of how Omni works on that platform: how the company architects its multi-agent system, in which several AI agents work together; how it designs and sizes its tools; and how it evaluates effectiveness. A recording of the session is available to watch.